**Unattended work after Claude Desktop relaunches**

Work could reach an organization's model provider while no one was at the computer, following a Claude Desktop change of December 17, 2026. In v19.39161.1 on third-party deployments, a Code session cut off by quitting or updating the app resumed the next time the app launched, and nobody had to open the session first. Tasks behaved the same way. The way for people to prevent it was to press Stop before they quit.